# Glossary: AWS terms in EFS customer-owned storage

Enterprise Frontier Safeguards (EFS) is in beta. Its customer-owned storage feature keeps a workspace's Sealed Safety Data in a bucket that you own. These entries cover Amazon S3 and the bucket that Anthropic's setup file (CloudFormation or Terraform) creates.

**Bucket region.** The place where the cloud provider stores the bucket's objects. It has no bearing on where Claude model inference runs or on where Anthropic processes your data.

**Bucket KMS key.** The bucket's default encryption key, which encrypts what Anthropic writes there. The bucket names it by key ARN and has S3 Bucket Key on. It is single-region, has rotation on, and is administered by your account. Neither Anthropic nor the IAM roles appear in its key policy.

**Customer-managed encryption key.** A separate key that you attach to a workspace. It isn't the bucket's key.

**Resource control policy (RCP).** A policy of your AWS organization. If one denies AWS STS actions to outside principals, AWS won't let Anthropic assume your IAM roles even when their trust policies are right, and **Test setup** in the Claude Console fails at the roles until Anthropic's account is exempted.

**`804820989669`.** The Anthropic AWS account that assumes your roles and, as those roles, works in Amazon S3 and AWS KMS.

**`915198916910`.** The Anthropic account that calls a workspace's customer-managed encryption key in AWS KMS. Add it to the RCP exception when a Claude Platform workspace uses such a key and the deny statement covers AWS KMS actions.

**S3 Inventory reports.** Daily reports for `slab/` and `media/`, delivered to `inventory/` in the same bucket. Two further reports cover those prefixes under `safeguards-data/` and land in `safeguards-data/inventory/`. The bucket policy allows Amazon S3 to deliver them, and they expire after 14 days.